**Improving a system prompt after a test run**

Once an agent has been tested, its author finds the places where it struggled and then revises the system prompt in three ways: supplying guidance that was missing, clearing up ambiguous instructions and adding process steps for edge cases. The fifth and last step is to test again. The plugin-dev toolkit for Claude Code plugins describes this routine in `system-prompt-design.md` under the heading "Iterate Based on Results".